**Q: Curious about the control flow. After a Claude Managed Agents agent starts a script under async tools, does it have to wait for the script to finish before it acts again?**

A: No. A script ending is just one of three things that end the wait. With async tools (beta), the agent calls tools through short scripts, and it waits until any of these happens:

1. A script gives output.
2. A script ends.
3. A message arrives.

The agent then has three options: respond, start more scripts, or go back to waiting. For example, if a deploy script is still running and you send "draft the release note", your message ends the wait and the agent can reply while the deploy continues. It can then wait again until the script gives output or ends.